A platform administrator named Tomás maintains the outbound proxy rules for his company's backend. He allowed PUT and PATCH for edits, assuming that changing the container an agent remembers things in would use one of those verbs, and now every edit from the TypeScript service is blocked.

His service uses memory stores, a beta resource of the Anthropic TypeScript SDK, and their update method uses POST. `client.beta.memoryStores.update(memoryStoreID, { ...params })` sends POST /v1/memory_stores/{memory_store_id}, with neither PUT nor PATCH involved. Reading a single store with `client.beta.memoryStores.retrieve(memoryStoreID, { ...params })` sends GET to that same path. Each of the two methods returns a `BetaManagedAgentsMemoryStore`.

```ts
const current = await client.beta.memoryStores.retrieve(memoryStoreID, { ...params });
const updated = await client.beta.memoryStores.update(memoryStoreID, { ...params });
```

The fix for Tomás is to permit GET and POST on /v1/memory_stores/{memory_store_id}.